`agent-memory-2026-07-22` is the beta header for memory store requests in Claude Managed Agents; memory stores hold text documents that agents keep across sessions. It must not be combined with `managed-agents-2026-04-01` on such a request, since sending both returns a `400` error. If your code sets beta headers explicitly, swap `managed-agents-2026-04-01` out for `agent-memory-2026-07-22` on memory store calls instead of appending a second beta. Amazon Bedrock is the exception: memory store requests there use `managed-agents-2026-04-01`.